Before defining a custom tool for a Claude Managed Agents agent, check whether a built-in tool already covers the job. The agent can work in its sandbox with bash, with read, write and edit, with glob and grep, and with web fetch and web search. Those eight built-in tools are grouped under one feature, the agent toolset.